**Drug Trials and Device Trials Compared: Events of Special Interest**

The clinical-trial-protocol skill in Anthropic's anthropics/healthcare repository supports drugs (the IND pathway) and medical devices (the IDE pathway). Its `04-protocol-operations.md` subskill allots 30 lines to subsection 8.3.8, Events of Special Interest, meaning intervention-specific events that need special monitoring. The neighboring subsections cover adverse event reporting (8.3.5, about 50 lines), serious adverse event reporting (8.3.6, 80 lines), reporting to participants (8.3.7, 30 lines) and pregnancy (8.3.9, 40 lines). The result is preliminary, carries no FDA or IRB approval, and is not medical, legal or regulatory advice.

| | Drugs and biologics | Devices |
|---|---|---|
| Events listed | Infusion reactions (hypersensitivity, cytokine release syndrome); immune-related events for immunotherapy (pneumonitis, colitis, hepatitis, endocrinopathies, dermatitis, neuropathies); cardiotoxicity, nephrotoxicity, hepatotoxicity, neurotoxicity; hypersensitivity reactions such as anaphylaxis; tumor lysis syndrome for oncology interventions | Malfunction (any failure to operate as intended); migration or displacement; fracture or breakage; surgical site and device-related infections; need for removal or revision; device-related thrombosis or embolism |
| Sponsor notice | Within 24 hours | Within 24 hours; malfunctions go immediately to sponsor and manufacturer |
| FDA report type | IND Safety Reports, 21 CFR 312.32 | IDE reports, 21 CFR 812.150 |

A malfunctioning device may also have to be returned for analysis.

FDA reporting belongs to the sponsor in both kinds of trial, and the skill gives one set of deadlines for unexpected related serious adverse events (SAEs). Fatal or life-threatening ones need an initial report in 7 calendar days and follow-up at 15 days, while the others are due in 15 calendar days. The IND or IDE annual report summarizes SAEs.